A ticketing startup runs its backend in Go and its partner connector in C#. Mateo, the lead developer, wants both codebases to inspect and rewrite MCP traffic in the same way, without inventing a design twice. The MCP Interceptors Working Group is working toward this. Interceptors are a planned MCP primitive with two types: validators, which inspect and return pass/fail decisions, and mutators, which transform context payloads. Among the success criteria in the group's charter of 2026-04-21 are reference implementations in at least two Tier-1 SDKs, and the charter names Go and C#. Both the Go SDK and the C# SDK reference implementations were listed as In Progress, with no target date. Mateo's two languages match the named ones, but neither implementation was marked complete in that charter.